**Where to copy case IDs from**

Copying case IDs from the original eval definition can leave a split whose entries are spelled differently from the result rows. An eval runner for a Claude app that cleans up ids for use in file paths writes its rows under the cleaned-up form. The reliable place to copy from is the runner's own baseline output: take the `prompt_id` values in `baseline/results.jsonl` character for character and record those as the split in `_state.json`, the hill-climbing state file.